**Where are the batch and cache rates for Claude?** *The model comparison table gave me $2 per million input tokens and $10 per million output tokens for Claude Sonnet 5.6, and that's all I found.*

Those are the base token prices. The complete pricing is on the Pricing page of the Claude Platform docs, at platform.claude.com/docs/en/about-claude/pricing, and it includes batch discounts and prompt caching rates. When you read the caching figures, take the ones for the model you actually run. The price of a cache read differs by model, so no single number holds across the lineup, and a rate noted for one model shouldn't be carried over to Claude Sonnet 5.6 without checking.